# Design note: the resume loop for an agent with tools

An agent built on the Claude API can use Resumable Messages (beta, header `resumption-2026-10-08`) so that a long turn finishes across several requests. Without the SDK's automatic resuming, the agent enables the feature on its first request and keeps returning each paused response's resumption token until the turn is over.

**Loop condition.** The loop runs while `stop_details.resumption` has the type `available`. Each pass adds the response's `content` to the turn's `assistant` message, copies that response's token into `resumption.token`, and resends the request. Only the fields that are permitted to change may differ from the earlier request.

**Client tool calls.** A `tool_use` block is Claude's call to a tool, and a `tool_result` is the application's answer. A paused response can contain a complete `tool_use` block. During a resume, that block goes back with the other complete blocks and without a `tool_result`.

**Containers.** When a response in the turn returned a `container`, the resuming request includes the container ID in addition to the token. The agent's per-turn state therefore holds the request, the accumulated blocks, the latest token and the container ID.

**Spending and failures.** The loop should have a second exit, which is a budget for the turn. The API charges for each request it serves, and retried requests count like any other. A retry after a failure can also execute server tools again, so the retry path is not free of side effects.